# How to Read the MCP 2026-07-28 Specification Before Implementing It

These steps are for developers about to implement the Model Context Protocol (MCP), the open protocol that links LLM applications to external data sources and tools.

**Step 1: Start from the authority.** Specification version 2026-07-28 defines the authoritative protocol requirements. It is based on a TypeScript schema kept at `schema/2026-07-28/schema.ts` in the `modelcontextprotocol/specification` repository on GitHub.

**Step 2: Watch the capital letters.** The words "MUST", "MUST NOT", "REQUIRED", "SHALL", "SHALL NOT", "SHOULD", "SHOULD NOT", "RECOMMENDED", "NOT RECOMMENDED", "MAY" and "OPTIONAL" carry the meanings given in BCP 14 (RFC 2119 and RFC 8174). They do so when, and only when, they are written in all capitals.

**Step 3: Learn the base protocol.** Messages use the JSON-RPC format. Requests are stateless and self-contained, and capabilities are negotiated per request.

**Step 4: Note the additional utilities.** There are seven: progress tracking, cancellation, subscriptions, completion, pagination, caching and error reporting.

**Step 5: Plan for security work that the protocol leaves to you.** MCP opens paths to arbitrary data access and code execution, and it cannot enforce its security principles at the protocol level. Implementors therefore SHOULD:

1. build robust consent and authorization flows into their applications,
2. document security implications clearly,
3. implement appropriate access controls and data protections,
4. follow security best practices in their integrations, and
5. consider privacy implications in their feature designs.